**Q: We already use one of the security platforms that supports Claude. I'm assuming my team will have to watch a whole separate dashboard for Claude data, though. Is that how it works?**

Not according to Anthropic. Its May 21, 2026 announcement said that an organization already using one of the supported security and compliance platforms enables coverage of its Claude usage by connecting and configuring its Claude instance. After that, the data flows into the same dashboards and alerting workflows that the organization uses for everything else. Anthropic described this setup as "straightforward." The data comes through the Claude Compliance API, which provides conversation content from Claude Enterprise and activity events from Claude Enterprise and the Claude Platform.